**Remote compute** is the part of the Claude desktop app that lets Claude Science (beta) use a server or cluster from Cowork. A member goes to **Science** in the app's sidebar and selects **Add compute** under **Remote compute**. Next they pick an existing machine or add one to connect over SSH, select **Start new task**, and send the message. These steps serve organizations that use Claude Science in Cowork, whether because they have zero data retention for Claude Code or because they keep **Chat and Cowork unified** off.